Carried-over thinking in a Claude API tool loop is charged as input. The term means reasoning that Claude produced in previous requests of the same assistant turn, where a turn is the whole loop of tool calls and tool results up to Claude's full response. That reasoning stays in the context on every model, so each later request of the turn counts it as part of its billed input.